**Draft-07 MCP schemas to 2020-12: what changes, and in what order?**

SEP-1613, the Model Context Protocol (MCP) proposal created on 2025-10-06, made JSON Schema 2020-12 the default and flagged two draft-07 patterns that may need migration. The `dependencies` keyword becomes `dependentSchemas` plus `dependentRequired`, and positional array validation becomes `prefixItems`.

The suggested strategy has two steps. First, declare draft-07 explicitly during the transition, because a schema with no `$schema` field defaults to 2020-12:

```json
{
  "$schema": "http://json-schema.org/draft-07/schema#",
  "type": "object"
}
```

Then update the schema to 2020-12 features. Basic schemas using `type`, `properties` and `required` work across versions. SEP-1613 is a historical record, and the current MCP specification and changelog are authoritative.